**Q: Is web access for a Managed Agents agent all or nothing? I want my researcher to read a few trusted education sites, not the whole internet.**

There is a middle option. In Claude Managed Agents (beta), the configuration of the web tools, `web_search` and `web_fetch` in the `agent_toolset_20260401` toolset, accepts allowed-domain and blocked-domain lists. A production deployment can use them to fence an agent to the sites it should trust, such as restricting a standards researcher to the standards sites you rely on. For an agent that should have no web access at all, the config can instead disable each tool, for example `{"name": "web_search", "enabled": False}` in Python.